**Getting a word in during a long test run**

Halfway through a ten-minute test suite that Claude Code launched, Ravi realizes that he forgot to mention a renamed module. His habit is to sit on the message until the tests finish, because pushing it through used to end the turn.

He can use "send now", bound to ctrl+enter or to the sequence ctrl+x ctrl+s. Claude Code 2.1.281 (September 23, 2026) changed send now to move running tools to the background instead of cancelling the turn. On that version, Ravi types his note about the module and presses ctrl+enter; the test command moves to the background and the turn is not cancelled. To check on background work afterward, he can open `/tasks`, the background tasks list.